**Our org just applied the unified HIPAA configuration. Where do I switch on cloud scheduled tasks?**

Wait one hour after the configuration is applied, then have an Owner go to Organization settings > Capabilities > Remote sessions. Some organizations see Routines there instead of Scheduled tasks.

Order matters on this Claude Enterprise setting. Unified Claude, the experience that combines chat and Cowork, has to be on first, or cloud tasks created in chat or Cowork fail. To enable it, open Organization settings > Capabilities, make sure chat and code execution are on, and turn on Chat and Cowork unified. Review existing Claude Code routines beforehand too, since they start running again by themselves once scheduled tasks are on.